# Worked Example: The Smallest Zoom Video SDK UI Toolkit Session

The Zoom Video SDK UI Toolkit is a prebuilt video interface library for the web. The `ui-toolkit/web` skill, part of the partner-built Zoom plugin in the anthropics/knowledge-work-plugins repository, gives this minimal working example:

```javascript
import uitoolkit from "@zoom/videosdk-zoom-ui-toolkit";
import "@zoom/videosdk-ui-toolkit/dist/videosdk-zoom-ui-toolkit.css";

const config = {
  videoSDKJWT: "YOUR_JWT",
  sessionName: "test-session",
  userName: "User",
  featuresOptions: {
    video: { enable: true },
    audio: { enable: true }
  }
};

uitoolkit.joinSession(document.getElementById("container"), config);
uitoolkit.onSessionJoined(() => console.log("Joined"));
uitoolkit.onSessionClosed(() => uitoolkit.destroy());
```

**Imports.** The first line loads the library under the name `uitoolkit`, and the second loads its stylesheet. The two paths are spelled differently in the example: the library comes from `@zoom/videosdk-zoom-ui-toolkit`, while the stylesheet path begins with `@zoom/videosdk-ui-toolkit`.

**Configuration.** Four keys make up the object. `videoSDKJWT` holds the JWT, the token that authenticates the join, and `sessionName` and `userName` name the session and the participant. The strings "YOUR_JWT", "test-session" and "User" are placeholders to be replaced with real values. Nested inside `featuresOptions`, both `video` and `audio` are turned on with `{ enable: true }`.

**Joining.** `joinSession` takes two arguments: a container DOM element, found here by the id `container`, and the config object. On the next line, `onSessionJoined` registers a callback that logs "Joined".

**Cleanup.** The last line ties `destroy()`, which cleans up the toolkit instance, to the `onSessionClosed` event. That line is required by the skill's must-remember rules, which tell developers to call `destroy()` on cleanup every time and never to skip the `onSessionClosed` cleanup.